**Q: I run a little shop and I'd love Claude's help with our customer reviews and with how we show up in search. What has to be hooked up in Anthropic's Small Business plugin before I can try either?**

For search, nothing. The `seo-ai-visibility` skill is web-native: it needs no connector and crawls any public site. Shopify and Wix are optional.

For reviews, the connected path of `review-reputation` opens with any one of three kinds of tool: a CRM (HubSpot, Monday.com, Salesforce or Zoho CRM), a payments connector (PayPal, Square or Stripe), or a storefront (Shopify or Square). It can optionally use Gmail or Microsoft 365 and Zoho Desk. If none of these is connected, it falls back to reviews that you paste or export, plus the web.